**Inputs and output of the Claude API's `count_tokens`, in brief?**

You supply two things: `model`, the ID of the Claude model to count against, and `messages`, a list of messages. A single user message holding your text works. The count comes back in the response's `input_tokens` field. In the Anthropic Python SDK:

```python
from anthropic import Anthropic

client = Anthropic()
text = "Summarize the release checklist."
resp = client.messages.count_tokens(
    model="claude-opus-5-6",
    messages=[{"role": "user", "content": text}],
)
print(resp.input_tokens)
```

The underlying endpoint is `POST /v1/messages/count_tokens`. Set `model` to whichever ID your inference request will use, as the token count is specific to the model.